**`billing:attribution` scope**

`billing:attribution` is the OAuth scope for Linked billing, the beta Claude Platform OAuth feature that bills Claude API requests to a customer's Claude organization. Send it as `scope` in the pushed authorization request to `auth.claude.com`. To also get a refresh token, add `offline_access`, which needs **Offline access** turned on for your app:

```json
"scope": "billing:attribution offline_access"
```

Whether you need a refresh token depends on how your back end bills.